A reviewer at an insurance-claims software vendor wants to see only one client's items when the Java backend polls Anthropic for Enterprise Frontier Safeguards (EFS) Safety Cases. The vendor holds this client's bucket, so its team does the reviewing.

The poll accepts a filter: add the customer's user profile ID as the `user_profile_id` query parameter. Java spells it `userProfileId`, PHP `userProfileID`, and C# and Go `UserProfileID`.

That filter can miss a Safety Case, so an empty or short result isn't proof that nothing else exists. To check, the developer lists Safety Cases without the parameter and matches the client's ID against `transcripts[].user_profile_id`. In Java that path is `transcripts[].userProfileId`, in PHP `transcripts[].userProfileID`, and in C# and Go `Transcripts[].UserProfileID`.